# How to build a support agent that remembers customers and quotes documentation

This guide assembles a `tools` array for a Claude API support agent. Anthropic's tools are built to be combined, and familiar pairings serve as starting points that you can mix. Here two patterns are merged into one agent.

**Step 1: add discovery.** Include the web search tool so that the agent can surface candidate URLs for a customer's question.

**Step 2: add retrieval.** Include the web fetch tool, which pulls a complete page. Support answers often live in long-form content such as documentation pages, articles or specifications, where a snippet shows too little. With the full text, Claude can cite particular passages. Search and fetch together form the cite-then-fetch pattern: Claude inspects the search snippets and fetches just the two or three results that appear relevant, so nothing has to be fetched in bulk at the start.

**Step 3: add persistence.** Include the memory tool, which keeps state across conversations. It lets a support agent recall a customer's earlier issues, and it would equally let a project assistant track decisions from the previous week.

**Step 4: put all three in one array.**

```json
{
  "tools": [
    { "type": "web_search_20260209", "name": "web_search" },
    { "type": "web_fetch_20260209", "name": "web_fetch" },
    { "type": "memory_20250818", "name": "memory" }
  ]
}
```

The snippet covers only `tools`; the rest of the request is omitted.

**What to expect from the mix.** Search and fetch behave exactly as they would without memory. The memory tool contributes somewhere for Claude to write facts down and look them up later, so that details of an earlier issue are not lost at a context window reset.